A grocery chain's mailer sends store managers a digest of who took which Claude course. The first draft reads an email address from every record with no check, and the reviewer asks whether that will keep working.

It might not. In the Admin API's list of Claude Academy enrollments, each record's `actor` describes whom the enrollment belongs to, and Anthropic can add types of actor. Fields such as `user_id` and `email_address` should be read only after confirming that `actor.type` is `user_actor`. With the Python SDK:

```python
import anthropic

client = anthropic.Anthropic()

enrollments = client.organization.academy.enrollments.list(
    order_by="updated_at", order="asc", limit=1000
)

for enrollment in enrollments:
    if enrollment.actor.type != "user_actor":
        continue
    print(enrollment.actor.email_address, enrollment.course_title)
```

The mailer runs with an Enterprise Admin API key that has the `read:academy` scope, in a Claude Enterprise organization without HIPAA readiness enabled.